# Decision guide: `resume` or continue with an Agent SDK session store

When a Claude Agent SDK app has a session store attached (a `SessionStore` adapter that mirrors transcripts to your backend), there are two ways to pick up earlier work. With both, the SDK consults the store before the Claude Code subprocess is spawned.

**Choose `resume` when you know the session ID.** The store is asked for exactly that session. The option is named `resume` in both TypeScript and Python.

**Choose continue when you want the latest session.** Pass `continue: true` in TypeScript or `continue_conversation=True` in Python, and the store is asked for its newest session.

## What happens if the store has nothing

On a miss, the SDK runs under your real config directory, and the result depends on the option and the language:

| Option | SDK | Outcome when the store has nothing |
| :- | :- | :- |
| `resume` | TypeScript and Python | The ID passes through to the subprocess, which resumes the local transcript exactly as it does without a store |
| `continue: true` | TypeScript | A fresh session starts |
| `continue_conversation=True` | Python | The newest local session is continued |

`resume` is the option whose fallback matches across languages. The continue options diverge: TypeScript begins anew, while Python picks up a session from local disk.

## What remains afterwards

A run that did resume from the store has its local copy deleted at run end, which leaves the store as the only durable copy. After a fresh session, or a resume for which the store had nothing, the local transcript under your config directory outlives the run and the store receives a copy.